**Briefing: the Qdrant Skills plugin**

Qdrant Skills is a plugin listed in the Claude plugin marketplace at claude.com/marketplace/plugins/qdrant-skills. Its maker is Qdrant, and it supplies agent skills, meaning skills meant for an AI agent to use, for Qdrant vector search. Vector search is the retrieval of items by comparing their numerical representations, called vectors.

**Subject areas**

The marketplace listing names eight areas that the skills cover, in this order:

1. Scaling
2. Performance optimization
3. Search quality
4. Monitoring
5. Deployment
6. Model migration
7. Version upgrades
8. SDK usage

These areas fall loosely into groups. Deployment, scaling and monitoring concern running Qdrant. Performance optimization and search quality concern how well it works. Model migration and version upgrades concern changing an existing setup, and SDK usage concerns writing code against Qdrant. The grouping is a reading aid, since the listing itself presents the eight topics as a single list.

**Languages and platforms**

An SDK, or software development kit, is the set of tools that a program uses to work with a product from a given language. For SDK usage, the Qdrant Skills listing names six languages and platforms: Python, TypeScript, Rust, Go, .NET and Java.

**Attribution**

The "Made by" field on the marketplace page reads Qdrant, so the plugin's maker and the vector search product that it covers share one name.